**Q: Should I resend my mode instruction as a system message every turn, maybe polishing the wording as I go?**

Neither. On a Claude model that accepts system messages, add a `role: "system"` message only at the moment something has actually changed, for example when your agent leaves plan mode. Turns where nothing changed need no new one.

Once sent, the message is part of the history and stays put for the rest of the conversation. On models with preserved thinking, where Claude keeps its earlier thinking between Claude API requests, rewording or deleting that message invalidates the thinking that follows it, and the request can then fail the prefix check with a 400 error. When the instruction changes later, append another system message at that point.